**Q: I canceled a Claude dream partway through. I figured that wipes its output and freezes the token count, but the numbers moved again afterward. What's going on?**

Neither assumption holds. In the Claude Dreams API (beta), a dream is an asynchronous job that reorganizes a memory store, and `status` `canceled` means a cancel request stopped it before it reached `completed` or `failed`.

Its `usage` token counts can keep changing after the cancel, which explains the movement you saw. The output isn't wiped either: if `outputs` references a memory store, that store keeps what the dream wrote. The array can stay empty if the cancel came before the dream recorded an output store. The `canceled` status itself is final and doesn't change again.